**Runbook review: Argo CD teardown of a Claude Enterprise MCP tunnel**

A draft runbook for an Argo CD install of an MCP tunnel stack contained this block:

```bash
kubectl -n mcp-tunnel scale deployment/mcp-tunnel --replicas=0
kubectl -n mcp-tunnel wait --for=delete pod --timeout=330s \
  -l app.kubernetes.io/instance=mcp-tunnel,app.kubernetes.io/component=gateway &&
  helm uninstall mcp-tunnel -n mcp-tunnel
kubectl -n mcp-tunnel delete secret mcp-tunnel tunnel-connect
```

**Comment 1.** On Argo CD, automated sync has to be turned off before these commands run. Add that as the first line of the runbook.

**Comment 2.** Take out `helm uninstall` and the `&&` before it, since Argo CD and `kubectl apply` installs leave both out. When the pods are gone, delete this install's Application. A `kubectl apply` install would delete the resources in its manifests instead.

**Comment 3.** The Secret deletion is in the wrong place. It belongs to the last step, after an Owner has archived the tunnel.

**Comment 4.** Two fixed names may miss some Secrets. Besides `mcp-tunnel` (the CA and server certificate stored by setup) and `tunnel-connect` (the connect token), an install can hold `tunnel-setup` (the setup token), `tunnel-ca` (your own certificate authority) and `tunnel-tls` (your own server certificate). A name also changes when a connect token or your own CA is replaced. Run `kubectl -n mcp-tunnel get secrets` and name what it finds.

**Comment 5.** Add a branch for a failed setup Job or its pods that remain:

```bash
kubectl delete job,sa,role,rolebinding,netpol -n mcp-tunnel \
  --field-selector metadata.name=mcp-tunnel-setup
```

If an object still stays under Argo CD, remove its `argocd.argoproj.io/hook-finalizer` finalizer. One way to do that is `kubectl edit`.